The `/model` picker in Claude Code reflects Zero Data Retention (ZDR) limits on Claude Fable 5.2, Fable 5.1 and Fable 5. Where a ZDR organization on Claude for Enterprise can't use these models, the picker either omits them or shows them as disabled. The server also rejects requests for them regardless of client configuration.